A fund's operations technology team wants an automated worker that reconciles positions using the firm's own data and its own procedure. The developers do not want to write the agent machinery from scratch.

The Claude Agent SDK (software development kit) is what Anthropic's guide "The AI investment firm" offers for this. It packages the agent loop behind Claude Code as a library. Because the loop comes as a library, the firm's developers can build their own agents on it. The guide lists four uses: research, risk, reconciliation, or surveillance. Agents built this way work with the firm's data and follow its methods. The team builds its reconciliation agent on the SDK, and colleagues in risk or research could build their own agents with the same library.